**Interview question: who parses the JSON, you or the SDK?**

*Prompt.* You send a plain JSON schema to Claude structured outputs, the Claude API feature that makes a reply conform to a schema. Explain how the result reaches your code in Python and in TypeScript.

*A strong answer starts with the method names.* The raw-schema pattern in the Python SDK uses `messages.create()`, and the caller does the decoding. Here `schema` is a JSON schema dict and `messages` is the conversation list:

```python
response = anthropic.Anthropic().messages.create(
    model="claude-opus-5-6",
    max_tokens=1024,
    messages=messages,
    output_config={"format": {"type": "json_schema", "schema": schema}},
)
contact = json.loads(
    next(block.text for block in response.content if block.type == "text")
)
```

`contact` ends up as an ordinary dict, with JSON `true` converted to `True`.

The TypeScript SDK pattern uses `messages.parse()`, and the value arrives decoded:

```typescript
import { jsonSchemaOutputFormat } from "@anthropic-ai/sdk/helpers/json-schema";

const client = new Anthropic();
const response = await client.messages.parse({
  model: "claude-opus-5-6",
  max_tokens: 1024,
  messages: [{ role: "user", content: "Extract: John Smith wants a demo." }],
  output_config: {
    format: jsonSchemaOutputFormat({
      type: "object",
      properties: { name: { type: "string" } },
      required: ["name"],
      additionalProperties: false
    } as const)
  }
});
console.log(response.parsed_output);
```

*Follow-up: what does the helper take?* Its argument is the schema object itself, and Zod does not have to be installed.

*Follow-up: what is the type of `parsed_output`?* With the inline `as const` schema above, it is `{ name: string } | null`, so the code should handle `null`. An imported or generated schema gives `unknown`.

*Follow-up: does the helper validate the response?* No. Unlike `zodOutputFormat()`, `jsonSchemaOutputFormat()` won't catch a violation of a constraint that the API doesn't support, such as `minimum`.